**Q: Our payer team has a folder full of contracts. Does Anthropic publish anything that can answer questions across all of them?**

Anthropic's Claude for Healthcare plugin, published in the GitHub repository anthropics/healthcare, includes a skill called Contract Reasoning (`skills/contracts`). It takes questions in plain English and answers them across a corpus, meaning a collection of contract documents, with verified citations. Its listed audiences are payers and providers.

The whole plugin is experimental. It is under active development and provided as-is for evaluation against test or sandbox systems. It is not validated for clinical use, and it should not drive patient-care or coverage decisions without qualified human review.